Email aliases for users' old addresses should be kept in Google Workspace after an organization using Claude SSO changes everyone's primary email to a new domain, in the custom attribute procedure used without directory sync (SCIM). The address on an existing Claude account can't be changed, and Claude still sends account emails to the old address. Data export codes are one example of such messages.